Forty pages from a software supplier land on a paralegal's desk, and he needs the basic shape of the deal before anyone argues about clauses. Step 1, Orient, of the vendor-agreement-review skill in Anthropic's commercial-legal plugin covers this. Claude is told to read the whole agreement once, fast, and fill in a table.

The table records the agreement type (MSA, SaaS subscription, professional services, license or other) and which side the company is on; the plugin assumes customer and flags it if not. It names the counterparty and whether it is a BigCo that won't negotiate or a startup that will. It also captures the annual or total contract value if stated, the term and renewal mechanics, whether the DPA (the document holding the data terms) is attached, referenced by URL or missing, and whether the order form is separate or integrated.